**An outdated system prompt still sitting in Claude's cache**

After rewriting a system prompt, a developer may look for a way to purge the old cached version from the Claude API. There is none: the cache can't be cleared by hand. The old prefix goes away by itself once it has been inactive for at least 5 minutes. This automatic expiration is the standard behavior of prompt caching, the feature turned on with `cache_control` in the Messages API.